# How Access Tokens Travel Between an MCP Client and Server

The Model Context Protocol (MCP) authorization specification, version 2026-07-28, covers HTTP-based transports. Authorization is optional. Where it is used, the MCP client acts as an OAuth 2.1 client, the protected MCP server acts as an OAuth 2.1 resource server, and an authorization server issues access tokens.

**The client's side.** Token handling MUST conform to OAuth 2.1 Section 5, "Resource Requests". The token goes in the `Authorization: Bearer <access-token>` header, and that header MUST accompany every HTTP request from client to server. A token MUST NOT appear in the URI query string. An authorized call to list tools looks like this:

```http
POST /mcp HTTP/1.1
Host: mcp.example.com
Authorization: Bearer eyJhbGciOiJIUzI1NiIs...
Content-Type: application/json
Accept: application/json, text/event-stream
MCP-Protocol-Version: 2026-07-28
Mcp-Method: tools/list

{
  "jsonrpc": "2.0",
  "id": 1,
  "method": "tools/list",
  "params": {
    "_meta": {
      "io.modelcontextprotocol/protocolVersion": "2026-07-28",
      "io.modelcontextprotocol/clientInfo": {
        "name": "ExampleClient",
        "version": "1.0.0"
      },
      "io.modelcontextprotocol/clientCapabilities": {}
    }
  }
}
```

The client is also restricted in which token it chooses: it MUST NOT send anything other than a token issued by that MCP server's authorization server.

**The server's side.** On receipt, the server MUST validate the token as OAuth 2.1 Section 5.2 describes. It MUST also confirm, following RFC 8707 Section 2, that it is the token's intended audience, meaning the token was issued specifically for this server. A failed validation MUST be answered according to the error handling in OAuth 2.1 Section 5.3, and an invalid or expired token MUST receive HTTP 401.

Two further rules bound what a server may do with tokens. It MUST accept only tokens valid for its own resources, and it MUST NOT accept or transit (pass along) any others.